**A token that a second MCP server won't accept**

Consider two MCP servers behind one authorization server. An agent in a self-hosted Claude Managed Agents deployment requests access to the first by naming it in `resource`, and the token it receives must not be accepted by the second. The administrator arranges this through the token's audience, choosing one that the named server alone accepts. What a workload authorization grant buys, then, is a narrowly addressed, short-lived bearer token, with no refresh token attached.